**New key, right project, right workspace ID, and Claude Code still fails with `Google Cloud authentication failed` on Claude Models on Google Cloud (Anthropic managed). Surely valid credentials are all it needs?**

Valid credentials aren't enough. Two conditions on the Google Cloud side also have to hold, both for the project named in the `GCP project` line of `/status`.

First, the Google account or service account that runs Claude Code needs an IAM role on that project: either `roles/claude.user` or `roles/claude.admin`. You can grant it with the service's grant command, or ask a project admin to grant it.

Second, the `claude.googleapis.com` service must be enabled on that project. The service's account setup steps cover enabling it, and a project admin can also do it for you.